All of a bioinformatics student's tools and data sit in Ubuntu on her Windows PC, under Windows Subsystem for Linux (WSL 2). She wants Claude to analyze the files where they are.

Claude Science can connect to that Ubuntu installation with remote control, which links a machine over HTTPS with one command. Code then runs in a sandbox that limits which files and sites it can reach.

1. At claude.ai/science, select **Add compute** under **Remote compute** and copy the command.
2. Run it in the Ubuntu terminal. Sign in with the same Claude account and organization, and answer yes to the questions.
3. Back in the **Add compute** window, pick the machine and select **Start new chat**.

She leaves that Ubuntu terminal open to stay connected. After a restart, she runs the command again.